**Keeping your Claude work when joining an organization**

A Claude user who is joining a Team or Enterprise organization and wants earlier work in the new workspace does not need to run an export. Much of that work can be carried over directly, though some of it stays behind. The requirement is a matching email address: if the personal account and the organization use different addresses, the option is unavailable. This route is the move of a personal Claude account to a Team or Enterprise organization.